# Decision guide: weak signal or few peaks in nf-core/atacseq

This guide collects the thresholds and fixes for peak-related problems from the nf-core/atacseq 2.1.2 reference in Anthropic's bio-research plugin.

**Is the signal actually weak?** Two metrics address that question. FRiP, the fraction of reads in peaks, is poor below 15%, acceptable from 15-30% and good above 30%. TSS enrichment, the enrichment at transcription start sites, is poor below 4, acceptable from 4-6 and good above 6. The fragment sizes should also show nucleosomal periodicity, with nucleosome-free fragments at about 50 bp and mono-nucleosome fragments at about 200 bp.

**If FRiP is low,** check library complexity in the `plotFingerprint/` folder. The plugin's reference says that low FRiP may indicate over-transposition, and it offers this as a possible cause only.

**If the run finds few peaks,** there are two options. One is to lower the threshold:

```bash
--macs_qvalue 0.1
```

The other is to call broader peaks:

```bash
--narrow_peak false
```

The second option changes a default, because `--narrow_peak` is true unless set otherwise, and true gives narrow peaks.

**If the duplicate rate is high,** consider the input amount. High duplicates are normal for low-input samples, and the pipeline removes them by default.

**When writing a new command,** two further parameters from the reference's common list apply. The `--read_length` parameter, which is the read length for optimizing the MACS2 peak caller, defaults to 50. The `--genome` parameter has no default, and its listed values are `GRCh38`, `GRCh37` and `mm10`.